`portfolio-analyst` is part of Windsor.ai for Paid Media, the plugin Windsor.ai made for the Claude marketplace. It runs the same Windsor.ai review across many accounts at once. Those accounts can be every client of an agency, or every brand, site, location or market of one business. The output has one row per client or brand, with flags.